A brewery's inventory dashboard, written in C#, shows a badge for sessions whose agent can keep working during tool calls. After the team pointed the dashboard at its own self-hosted Claude Managed Agents server, the line that reads this setting began throwing an error.

The badge reads `async_tools`, the session field for async tools. A self-hosted Claude Managed Agents server leaves that field out of its session responses, and reading it there throws an error in the C# SDK, as it does in the Java and PHP SDKs. The dashboard should skip the read for sessions from that server.

Async tools should also be left off on such a server, so the brewery creates its sessions there without `async_tools={"type": "enabled"}`, and its agent waits for tool results before doing anything else. This applies to the self-hosted server specifically. A self-hosted sandbox is a different thing and shouldn't be confused with it.